Fatima, a DevOps engineer, published a Claude Code plugin and wants people who search by topic or tool to come across it.

The `keywords` field in `plugin.json`, the plugin's manifest, is an array of strings used for plugin discovery and categorization. The plugin-dev manifest reference shows its shape:

```json
{
  "keywords": ["testing", "automation", "ci-cd", "quality-assurance"]
}
```

The reference recommends 5-10 keywords that include functionality categories, technology names and common search terms, and it advises against duplicating the plugin name. It suggests four categories to draw from: functionality (`testing`, `debugging`, `documentation`, `deployment`), technologies (`typescript`, `python`, `docker`, `aws`), workflows (`ci-cd`, `code-review`, `git-workflow`) and domains (`web-development`, `data-science`, `devops`). Fatima picks `deployment`, `docker`, `aws`, `ci-cd` and `devops`, which covers all four categories with five keywords.